The write-title-and-tags skill in SEO Optimize Listing for Etsy, a Claude marketplace plugin, writes or improves an Etsy listing title and its 13 tags. It uses MakeBox keyword data when the seller is signed in, and it shows the source of each keyword. It is meant for when a seller asks for a better title, new tags or keywords.